**Warning staff before tokens run out**

Priya administers Claude Desktop for a translation bureau. She has been emailing reminders by hand because colleagues hit their token limit in the middle of a long contract. Claude Desktop v4.29.0 (2026-10-27) added a managed configuration key for the token limit warning: `inferenceTokenWarningPercent`, of type integer.

The name she uses depends on how she delivers the configuration. With device management (MDM), through a plist or the registry, she sets `inferenceTokenWarningPercent`. With a local configuration file or bootstrap remote configuration, the name is different: `tokenLimitWarningPercent`, nested under `appearance`.

```json
{
  "appearance": {
    "tokenLimitWarningPercent": "<integer>"
  }
}
```

She replaces the placeholder with a whole number. The key first shipped in v4.29.0.